**Code review: a date/time tool function for Claude (Python)**

This review covers a tool function, meaning a Python function that Claude can call when it needs more data. The comments follow the best practices taught in the Claude Academy course on Claude with Google Cloud's Vertex AI.

Submitted draft:

```python
from datetime import datetime

def f(x="%Y-%m-%d %H:%M:%S"):
    return datetime.now().strftime(x)
```

**Comment 1: naming.** Neither `f` nor `x` says what it is for. In a tool function for Claude, the function name and the parameter names should each make their purpose clear. Please rename them to `get_current_datetime` and `date_format`.

**Comment 2: validation.** The draft passes its argument straight to `strftime`. A tool function should always confirm that required parameters are present and valid before it does any work. Adding `if not date_format:` keeps an empty string from being used as the format.

**Comment 3: error text.** The author might object that Claude rarely sends an empty format string, and the course agrees that this mistake is rare. The message matters anyway. When a tool call fails, Claude sees the exact error message and might call the function again with corrected parameters. Text that names the parameter and the problem helps Claude work out the cause and the fix.

Requested revision:

```python
from datetime import datetime

def get_current_datetime(date_format="%Y-%m-%d %H:%M:%S"):
    if not date_format:
        raise ValueError("date_format cannot be empty")
    return datetime.now().strftime(date_format)
```

Approval is conditional on all three changes: the new names, the check for an empty format, and the specific `ValueError` message.